The ux-copy skill in Anthropic's Design plugin gives three instructions for confirmation dialogs. Make the action clear, asking "Delete 3 files?" rather than "Are you sure?". Describe the consequences, for example "This can't be undone". Label the buttons with the action itself, using "Delete files" / "Keep files" rather than "OK" / "Cancel".